An IT help desk at a university wants every new ticket posted in Slack to get its own conversation with Claude. A developer writes one request that sets up a brand-new channel and asks for that behavior at once, and the request is refused.

The behavior is the `thread` reply mode of the Claude Tag API (beta, Claude Enterprise organizations only), written as `{"type": "thread"}`. It starts a session in a thread under each new top-level message from a workspace member, though some messages don't start one.

Three kinds of channel can never use it:

- a channel in which Claude hasn't been used, even one that the same request sets up
- a code channel, meaning one that was started from another channel
- a channel shared with another organization or across workspaces

The help desk's new channel falls in the first group, because Claude hasn't been used there yet.